**Three ways to read from the Claude Files API**

The Files API of Claude Platform stores files that an application uploads. It has a single way in: UploadFile, a `POST` to `/v1/files`. Reading offers more choice, with three `GET` endpoints whose paths grow longer as the question becomes more specific.

The shortest path, `/v1/files`, is the address used for uploads. Under `GET` it becomes ListFiles and enumerates files. It suits an application that does not yet know which file it wants.

Appending an ID gives `/v1/files/{file_id}`, the GetFile operation. Its name invites a misreading, because GetFile returns the file's metadata and leaves the content where it is. The SDK method name is more direct: GetFile is called as `retrieve_metadata`.

Appending `/content` gives `/v1/files/{file_id}/content`, the DownloadFile operation and the counterpart to the upload. Of the three reads, this is the one that transfers the file's content back to the caller.

Consider a file browser built on these endpoints. The opening screen calls ListFiles. Selecting a row calls `retrieve_metadata` to fill a details panel. Only the "save a copy" button calls DownloadFile:

```
GET /v1/files                      opening screen
GET /v1/files/{file_id}            details panel
GET /v1/files/{file_id}/content    save a copy
```

Each request carries an API key and an `anthropic-version` header such as `2026-10-21`. The Files API is out of beta, so no `anthropic-beta` header is needed.